**Decision guide: choosing a verification flow in claude-agent-sdk-python**

The verify skill in the anthropics/claude-agent-sdk-python repository matches the test method to the code that changed.

**Is the change in the SDK or in `scripts/`?** The SDK is a library and is driven with `import claude_agent_sdk`. The files under `scripts/` are CLIs run by the release workflows, so they are verified by execution and not by import. Download tests must use stub `curl`, `bash` and `powershell` executables, because the real installer overwrites the developer's `claude` binary.

**Does the change affect version validation?** Run `update_cli_version.py <version>`, where the whole validator can be reached. A concrete version should be written to the file. The values `latest`, `stable`, `v2.1.207`, `next`, `2.1` and a quote-breakout string should each produce exit code 1, a distinct message and an unmodified file.

**Does the change affect download error handling?** Run `download_cli.py` against the stub `curl`. An HTML error page or an empty body should be refused by the body check without a retry. With `PATH` emptied, the missing `curl` should cause a fast failure in a single attempt. Setting `CURL_EXIT=22`, the stub's exit code, simulates a genuine transient failure, which should still run through 3 attempts.

**Does the change affect the Windows branch?** That code is guarded by `platform.system() == "Windows"` and cannot be reached on Linux by an ordinary run. A small runner forces it:

```python
patch.object(m.platform, "system", return_value="Windows")
```

Alongside the runner goes a stub `powershell` that reads the `-Command` text and honours `$env:CLAUDE_CLI_INSTALL_SCRIPT`. The skill calls this "the one place where forcing the platform is legitimate."